Beekeepers email hive-inspection notes to a co-op's Go service, which splits Claude's answer on colons and newlines to find two values. A single reworded line corrupts the record.

Structured outputs on the Claude API fit here, since the response follows a JSON schema included in the request. In the Claude Go SDK, `anthropic.NewClient()` creates the client and `client.Messages.New` sends an `anthropic.MessageNewParams`. Besides the model, the token limit and the user message, the params carry `OutputConfig`, whose `Format` holds the raw schema as a map.

```go
client := anthropic.NewClient()

message, _ := client.Messages.New(context.TODO(), anthropic.MessageNewParams{
	Model:     anthropic.ModelClaudeOpus5_6,
	MaxTokens: 1024,
	Messages: []anthropic.MessageParam{
		anthropic.NewUserMessage(anthropic.NewTextBlock(
			"Extract the inspection: Hive B7, queen spotted today.")),
	},
	OutputConfig: anthropic.OutputConfigParam{
		Format: anthropic.JSONOutputFormatParam{
			Schema: map[string]any{
				"type": "object",
				"properties": map[string]any{
					"hive":       map[string]string{"type": "string"},
					"queen_seen": map[string]string{"type": "boolean"},
				},
				"required":             []string{"hive", "queen_seen"},
				"additionalProperties": false,
			},
		},
	},
})
```

The JSON comes back in a text block of `message.Content`.